Which workspaces can Claude act on when it manages social content on a user's behalf? For the Ordinal connector in the Claude marketplace, the answer is only those that the user can already access in Ordinal. Sign-in goes through the user's Ordinal account. Ordinal is a social media platform that the listing calls LinkedIn-first and meant for B2B teams.